**Which Discord channel is for my specific MCP authorization topic? And where do the meeting notes end up?**

There is just one channel. All Model Context Protocol (MCP) authorization discussion takes place in `#auth-ig` on the MCP Contributors Discord, and no per-topic channels exist. Topics are separated by Discord threads instead, one thread per topic. A thread might be about a SEP number, a draft name, or a deployment pairing.

Agendas and meeting notes for the Authorization Interest Group are kept in the same channel, in an agenda thread created for each call. A link to that thread is cross-posted to GitHub Discussions in the `modelcontextprotocol/modelcontextprotocol` repository, because the group governance rules require it. You can therefore find the notes from either Discord or GitHub.